An escape-room company's booking assistant has four items on its wish list: one baseline for all of the vendor's remote actions, exceptions for a few of them, a caching marker, and protection against the vendor changing its action list mid-chat.

Each wish maps to an optional field of the `mcp_toolset`, the `tools` entry that configures a remote Model Context Protocol (MCP) server in the beta MCP connector for the Messages API:

| Field | Type | Purpose |
| --- | --- | --- |
| `default_config` | object | Settings for all tools in the set |
| `configs` | object | Per-tool overrides, with tool names as keys |
| `cache_control` | object | Prompt caching breakpoint for the toolset |
| `tools` | array | Pinned copy of the server's tool list |

Pinning works only with the `mcp-client-2026-09-15` or `mcp-client-2026-11-21` beta header; `mcp-client-2025-11-20` doesn't support it. The required fields remain `type` and `mcp_server_name`.